A provisioning job that plans to generate new API keys through the Claude Admin API should check the method list first. The endpoint coverage includes `create` for invites and workspaces, but not for API keys, where it names only listing and updating. This holds for the Python accessor `client.beta.organization.api_keys` and for the `ant` CLI group `ant beta:organization:api-keys`, both of which map to `/v1/organizations/api_keys`.